A developer at a wind-farm maintenance company wants to spot technicians whose Claude Enterprise usage has suddenly changed. Her first draft makes fourteen separate calls, one per day. The cost endpoint of the Usage and Cost Analytics API can cover the trailing 2 weeks with one daily-bucketed query, using an Admin API key with the `read:analytics` scope. In the Python SDK:

```python
client = anthropic.Anthropic()

cost_rows = client.beta.organization.analytics.cost.list(
    starting_at="2026-06-09T00:00:00Z",
    ending_at="2026-06-23T00:00:00Z",
    time_bucket_width="1d",
    actor_types=["user_actor"],
    group_by=["actor"],
    limit=1000,
)
```

Because `time_bucket_width` is `"1d"`, a technician gets one row for each day on which they had usage. The results are paginated, so her script has to go through every page before it holds each technician's full series.